**The validate-data workflow in sequence**

Anthropic's Data Analyst plugin includes validate-data, a skill for reviewing an analysis before stakeholders see it. Its workflow gives Claude eight steps in this order:

1. Review methodology and assumptions.
2. Run the pre-delivery QA (quality assurance) checklist.
3. Check for common analytical pitfalls.
4. Verify calculations and aggregations.
5. Assess visualizations.
6. Evaluate narrative and conclusions.
7. Suggest improvements.
8. Generate a confidence assessment.

Methodology comes ahead of the step that verifies calculations. Step one examines five things. The first is how the question is framed, meaning whether it is the right question and whether it could be read another way. The second is data selection, covering the tables or datasets and the time range. The third is the definition of the population, with attention to unintended exclusions. The fourth is the definition of metrics, which should be clear, consistent and in line with how stakeholders understand them. The fifth is the baseline and comparison, which asks whether the comparison is fair and whether time periods, cohort sizes and contexts are comparable.

Step two works through a checklist of data quality, calculation, reasonableness and presentation checks.

Step three is a systematic pass through a catalog of seven pitfalls. The catalog names join explosion, survivorship bias, incomplete period comparison, denominator shifting, average of averages, timezone mismatches and selection bias. The skill describes join explosion as a many-to-many join that silently multiplies rows, inflating counts and sums.

The rating comes last, after the numbers, any charts and the conclusions have been reviewed and improvements have been suggested.